**How do I keep Claude Code agent teams from getting expensive?**

Three habits help with agent teams, the Claude Code feature that runs several instances (teammates) with separate context windows:

1. **Run teammates on Sonnet.** For coordination tasks it offers a balance of capability and cost.
2. **Keep the team small.** Usage scales with how many teammates are active.
3. **Write focused spawn prompts.** The spawn prompt is the prompt that a teammate starts with, and everything in it sits in that teammate's context from the beginning.

On the third point, remember that teammates load CLAUDE.md, MCP servers, and skills automatically. Whatever you write in the spawn prompt is added on top of that, so pasting in material the teammate already loads only enlarges its context.